`resources.file` is one of the nested attributes under `resources` in the `anthropic_beta_deployment` resource of the Anthropic Terraform provider. It takes two optional strings. `file_id` is the ID of a previously uploaded file, and `mount_path` is the mount path in the container. When no path is given, the default is `/mnt/session/uploads/<file_id>`.

```terraform
file = {
  file_id    = "<file_id>"
  mount_path = "/mnt/session/uploads/<file_id>"
}
```